Update when you move is a setting that makes a custom widget in Claude for iOS (beta on Pro, Max, and Ultra) update as the user moves. After it's turned on, iOS asks to always allow location. Turning it on applies to all of the user's location widgets and allows the widget to access location in the background. The permission can be changed at any time in iOS Settings.